**Keyboard shortcuts in the Claude Code VS Code extension**

A keyboard shortcut of the Claude Code VS Code extension can fail when its keys are already in use by the operating system or by Claude Code itself. Two known cases show each kind of conflict. On macOS Tahoe and later, the system's Game Overlay uses `Cmd+Esc` by default, so VS Code never receives it. In the extension's prompt box, Claude Code uses `Ctrl+J` to add a new line until that key is unbound in `~/.claude/keybindings.json`, which requires extension version 2.1.309 or later.